**Can a person log in to Claude Platform interactively while our automated workloads use something else, or is it one credential type for all?**

Claude Platform offers three credential options, and each suits different cases: an API key, an interactive OAuth login, and Workload Identity Federation, abbreviated WIF. An interactive login therefore exists, and you choose among the three according to the situation.

When you work with more than one, the WIF reference is the material to study. It defines three things: the credential precedence order, the schema of the profile configuration file, and the layout of the configuration directory. The authentication overview covers the other question, which is when to use each of the three options.